After a marketing agency finishes a client project, its operations manager, Lucía, wants the service account used on that project taken out of the project's workspace. The Claude API handles this with Delete Service Account Workspace Member:

```
DELETE /v1/organizations/workspaces/{workspace_id}/service_accounts/{service_account_id}
```

Both placeholders need values: the ID of the workspace and the ID of the service account being removed from it. The Get and Update endpoints for a workspace's service account member share this path, so the DELETE method is what makes the request a removal. Lucía cannot use an Admin API key, since the endpoint does not accept one. She needs an OAuth access token with the `org:admin` scope, obtained from `ant auth login --scope org:admin` or from a workload identity federation rule.